Getting recurring numbers to arrive on their own, with enough surrounding picture to act on, takes two skills working in sequence in Anthropic's Small Business plugin: `report-builder` for the pack and `business-pulse` for the context snapshot. The reasoning given for pairing them is that owners know which report they want and are only missing its arrival on Monday without having to chase it. The skill that links the two is `report-pack`.